Outbound traffic from the render farm at an animation studio is limited to a short list of hosts, and `api.anthropic.com` won't be added. Artists still want Claude to query the job queue that runs there.

An MCP tunnel in Claude Enterprise covers this case when you use your own certificates. You create the certificate authority (CA), and an Owner (Owner or Primary Owner) adds it in claude.ai. With the CA added that way, the requirements of the tunnel stack, the software deployed for the tunnel, look like this:

| Item | Needed? |
| --- | --- |
| Connect token | Yes |
| Setup token | No |
| Access to `api.anthropic.com` | No |

The same arrangement suits a deployment that can't be given a setup token. The studio should keep the connect token in its plan, because bringing its own certificates doesn't remove that credential.